A genealogy app has Claude order parish record searches that run for several minutes. Its loop saves whatever Claude returns, and now and then a saved reply has nothing in it.

The app uses async tools on the Claude Messages API: it answers the slow call at once with a `tool_result` whose `status` is `"running"` and sends the outcome later. While such a call runs, the response that ends Claude's turn can be empty, meaning that its `content` has no blocks. Check for this and keep that response out of `messages`.

Once the search finishes, deliver it by the rules for a left-out response. Two results for one call need a response from Claude between them. If none follows the call's last result in `messages`, replace that result instead of adding a second, and keep its output if it was a progress update.